**A teammate told me a 403 on deleting a Claude Tag Bundle credential always comes down to one single error. True?**

Not true. The Claude API's beta Delete Bundle Credential endpoint (`DELETE /v1/organizations/claude_tag/bundles/{bundle_id}/credentials/{credential_id}`) has five separate codes under HTTP status 403:

- `api_key_scope_missing`
- `claude_tag_credentials_not_enabled`
- `claude_tag_writes_not_enabled`
- `compliance_configuration_restricted`
- `organization_level_scoped_api_key_required`

To see which one you hit, look at `error.details.error_code` in the response body. If it reads `claude_tag_credentials_not_enabled`, Bundle Credentials are not enabled for the organization, and an organization owner can delete the credential in claude.ai. The Claude API's general HTTP errors can also come back from this endpoint.